The Schedules tag of the Zoom Workforce Management API holds one endpoint, with the operation ID `listSchedules`:

```
GET /workforce-management/schedules/agents
```

Its summary in the Zoom plugin's reference (Anthropic's `knowledge-work-plugins` repository) is "List all schedule agents". A separate endpoint under the Reports tag, `GET /workforce-management/reports/schedules/agents`, carries that same summary but has its own operation ID, `listScheduleAgents`.